Has this session terminated, and what has it used so far? For Claude Managed Agents (beta), a Python program answers both questions with one request. It fetches the session's details by ID and reads two attributes on the result; `"terminated"` is one value the state can have. The request is `client.beta.sessions.retrieve`, and the attributes are `status` and `usage`.

```python
session = client.beta.sessions.retrieve(session_id="sesn_011CZxAbc123Def456")
if session.status == "terminated":
    print("Session terminated")
print(session.usage)
```